**Live splits and the course map need different treatment**

Spectators use a marathon companion app to ask Claude about two kinds of page: a leaderboard that updates throughout the race, and a course description that has not changed in months. Should the app always insist on a newly downloaded copy?

It should not. The Claude web fetch tool's `use_cache` parameter, available on `web_fetch_20260309` and later, defaults to `true`, meaning that cached content may be returned. Bypassing the cache adds latency, so it is meant for two situations only: the user explicitly asks for fresh content, or the source changes rapidly.

The leaderboard qualifies, so those Messages API requests send this tool definition:

```json
{ "type": "web_fetch_20260309", "name": "web_fetch", "use_cache": false }
```

Requests about the course description omit the parameter and keep the default:

```json
{ "type": "web_fetch_20260309", "name": "web_fetch" }
```